# How to Write Process Steps in a Prompt for Claude

Process steps are specific steps, written into a prompt, that Claude is asked to follow. They are one of two main ways to make a prompt specific. The other is quality guidelines, a list of qualities that the output should have.

**1. Check that the task benefits from steps.** They pay off most when the job involves critical thinking, a decision, a complex problem to troubleshoot, or several perspectives that Claude should take into account.

**2. State the task first.** A short story request serves as the example here: a character discovers a hidden talent.

**3. List the steps in the order they should happen.** One sequence for that story has Claude begin by brainstorming 3 talents that would create dramatic tension. It then picks the most interesting talent. Next it outlines a pivotal scene that reveals the talent. Last, it brainstorms 3 supporting character types that could increase the impact of the discovery.

**4. Add quality guidelines where the result needs limits.** The four story steps say nothing about length, so a line such as "keep under 1,000 words" still has a job to do. Pairing the two approaches is common in professional applications.

**5. Read the prompt for both halves.** Claude does better work when the instructions make clear what is wanted and also how to get there. The aim of this detail is to create the conditions for a good result, not to micromanage the model.